`CLAUDE_CODE_DISABLE_TERMINAL_TITLE`, when set to `1`, stops Claude Code from updating the terminal title at all. It differs from the `terminalTitleFromRename` setting, which leaves Claude Code in charge of the title and only picks between two options: the session name you set with `/rename` or `--name` (`true`, the default) or the title generated from the conversation (`false`).

```
CLAUDE_CODE_DISABLE_TERMINAL_TITLE=1
```